**The general-purpose subagent in Claude Code**

General-purpose is a built-in Claude Code subagent for complex, multi-step tasks that require both exploration and action. It handles complex research, multi-step operations, and code modifications, and it has every tool available to subagents. By default it runs on the parent conversation's model, following the subagent model order. Claude delegates to it when a task requires both exploration and modification, complex reasoning to interpret results, or multiple dependent steps.